**I'm filling in a library-approval form for Anthropic's Java client. It asks for the minimum runtime, whether blocking and non-blocking calls are both covered, and how requests get constructed. What do I put?**

For the runtime, write Java 8 or later, which is what the Anthropic Java SDK requires. For the call style, write both: a Java application can call the Claude API through the SDK synchronously or asynchronously. For request construction, write the builder pattern. You start a builder, chain one method per field, and call `.build()` to get the finished object:

```java
MessageCreateParams params = MessageCreateParams.builder()
    .maxTokens(1024L)
    .addUserMessage("Hello, Claude")
    .model(Model.CLAUDE_OPUS_5_6)
    .build();
```

The API calls are identical on every supported JDK. The Java 8 minimum describes the core library. The `anthropic-java-mcp` add-on states its own Java requirement, so check it separately if the form covers that artifact too.